**Plain `foreach` or something else for `ResultsStreaming`?**

*New to async C#. I've got a finished Claude message batch and I tried an ordinary `foreach` over the results call. Is that right? And what's on each element?*

Use `await foreach`. With the Anthropic C# SDK, results from the Message Batches API are iterated asynchronously:

```csharp
await foreach (var item in client.Messages.Batches.ResultsStreaming(batch.ID))
{
    if (item.Result.TryPickSucceeded(out var ok))
    {
        Console.WriteLine($"{item.CustomID} succeeded");
    }
}
```

Every `item` exposes two properties. `CustomID` is the label that you gave the request when creating the batch. `Result` is the outcome of that request, which you inspect with methods such as `TryPickSucceeded` and `TryPickErrored`. Rely on `CustomID` rather than loop position, because results can come in any order.